**I'm admin on our main Claude API org only. Enough to accept the ZDR terms for all of them?**

*We've linked a second Claude API organization and one on Microsoft Foundry. I assumed admin rights on the accepting org would do.*

That isn't sufficient in your setup. Whoever accepts the Platform Zero Data Retention terms on behalf of organizations linked in the Verification Portal has to be an admin of each linked organization. Three platforms are exempt from that requirement: Claude Platform on AWS, Claude Models on Google Cloud (Anthropic managed), and Microsoft Foundry. So your Foundry organization doesn't call for admin rights, but the second Claude API organization does. Either become an admin there too, or have someone who administers both Claude API organizations accept.